An organization on a Claude Team or Enterprise plan can still obtain a removed member's chats and project data, even though remaining members can no longer open those chats. The way to do so is a data export, run by the Primary Owner. Its contents may be affected by data retention settings, and projects in the new version of projects (beta) are not yet part of it.